The Artifacts resource of the Claude Compliance API consists of two endpoints, and both use the GET method. Each one identifies its target by an artifact version ID, supplied in the path as `artifact_version_id`. The first returns the metadata of that artifact version, and the second downloads its content.

```
GET /v1/compliance/apps/artifacts/{artifact_version_id}
GET /v1/compliance/apps/artifacts/{artifact_version_id}/content
```

The two paths differ only in the `/content` suffix on the download endpoint.